More than 130 indexed health authority databases form the factual base that one Claude Marketplace plugin claims to answer from. According to its page on claude.com, the product does comprehensive research and responds using facts it can connect directly to those databases. The product is Rhizome AI, and the label its listing gives Rhizome is "AI Regulatory Coworker".